# How the siege judge sets the goal in round 1

The `/math-proof:siege` skill in the math-proof plugin runs rounds in which a judge sub-agent writes queries for workers and appends lines to a ledger of PROVED, REFUTED and OPEN claims. The first planning step settles what the run is aiming at.

1. **Classify the task.** Either the problem fixes the claim to be settled, or it is open-ended, such as a request to improve, extend or strengthen a given work, or to find a significant result about something.

2. **Choose the statement.** For a fixed claim, the goal is everything posed, all parts included. For an open-ended task, the judge selects one precise statement, the most significant result it judges this attempt can establish.

3. **Write exactly one [GOAL] line.** It stays OPEN until settled, and it begins this way:

   ```
   OPEN: [GOAL] …
   ```

4. **Keep it to one sentence.** That limit holds for ledger lines generally, because the entire ledger is carried word for word into each later round and into the final proof assembly. The skill describes the ledger as the one memory of the attempt that cannot fold away.

5. **Do not aim low.** At any later planning step the judge may write a new OPEN [GOAL] line to replace the goal or to raise it, but the skill states that this option is no reason for a modest choice in round 1.

The classification in step 1 also governs what a later disproof means. If the problem posed the claim, a REFUTED [GOAL] line ends the run. If the judge picked the goal in round 1 of an open-ended task, a refutation leads to a replacement goal and further rounds.